To a supervisor at 6am, a crashed run, stale data and plain silence are indistinguishable, since each leaves nothing to look at. That argument, made in Anthropic's Claude for Manufacturing plugin, is why its overnight report finishes regardless of a missing export and opens by naming what is absent, counting the absence as a finding. When publishing the dashboard fails, the run likewise uses its fallback and reports having done so. The skill built this way is `morning-plant-pulse`.